**A reworded answer can still pass the Cookbook's RAG evaluation**

An answer about API keys that was more concise than its reference was marked true, and so was an answer about temperature that elaborated beyond its reference. Both kept every critical point of the reference answer and contradicted none of it. That is substance-based grading, the behavior Claude 3.5 Sonnet showed as LLM judge in the end-to-end evaluation of the Claude Cookbook's RAG (Retrieval Augmented Generation) guide, dated July 2, 2024. Differences in phrasing or length were not the test, though one unsupported extra claim did lead to a false verdict.